**New admin here. What will my users see in Claude Desktop if the SSH host fails the policy check? Does the session stop?**

The session keeps running. In Claude Desktop 3.6556.1 or later, a failed policy check in an SSH remote session shows this message, unless the session already displays the sandbox's `overridden` message:

```text
Your organization's policy isn't fully applied on <host>. Ask your admin or whoever manages that machine to check its Claude Code managed settings. Setting "parentSettingsBehavior": "merge" there usually fixes this, unless it's already set.
```

When Claude Code says which settings it applies, the message also lists the missing limits. On a device that uses the local configuration file, the text can begin with `The policy set in Setup` instead.